# Questions and answers: errors and coverage in Compliance API session endpoints

The Compliance API gives Claude Enterprise organizations two session endpoint families. The local one (`/v1/compliance/apps/sessions/local`) covers sessions on users' machines, and the remote one (`/v1/compliance/apps/sessions/remote`) mainly covers sessions in Anthropic-managed cloud environments. A session is one conversation with Claude.

**Why does my Admin API key get 403 Forbidden?**
Admin API keys (`sk-ant-admin01-...`) have no access to either family. Switching from local to remote paths changes nothing. The call needs a Compliance Access Key with the `read:compliance_user_data` scope.

**Can I edit or remove a session through these endpoints?**
No. The local and remote families are both read-only.

**What happens to a local session under zero data retention?**
If zero data retention (ZDR) is in effect for a local session, it does not show up in list results. Requesting it directly fails too: both the retrieve endpoint and the messages endpoint respond with 404.

**How do I tell those two failures apart?**
The 403 for an Admin API key follows the credential, so it affects calls to both families. The 404 for ZDR concerns particular local sessions and appears on the retrieve and messages endpoints.

**Which products have stable coverage?**
Three do: Cowork, in both its local and remote forms, Claude Code, and Claude for Microsoft 365.

**Which are still in beta?**
Beta coverage applies to Claude Science, the Claude add-ins for Google Docs, Google Sheets, and Google Slides, Claude in Chrome, Claude Tag, and the new projects experience. Status therefore follows the product and not the family: each family contains stable and beta products.